Marisol maintains scheduling software for a tutoring company and wants to add video calls to its C# desktop app. She opens an example project and cannot tell which files talk to Zoom's native library and which files draw the window.

The UI Integration Guide for Zoom Video SDK Windows, part of the Zoom plugin in Anthropic's knowledge-work-plugins GitHub repository, describes the WinForms sample `videosdk-windows-dotnet-desktop-framework-quickstart` as two projects. The SDK is native C++, so C# code reaches it through a C++/CLI wrapper.

`ZoomVideoSDK.Wrapper` is that C++/CLI bridge. `ZoomSDKManager.h` holds the managed class definition, and `ZoomSDKManager.cpp` holds the native-to-managed bridge.

`ZoomVideoSDK.WinForms` is the C# app. `ZoomSDKInterop.cs` is the high-level C# wrapper, `MainForm.cs` holds the UI and event handlers, and `Program.cs` is the entry point. Marisol's window changes belong in `MainForm.cs`.